Sensitive personal data doesn't belong in the `metadata` field of a profile on Claude Platform. That field, like `name`, lies outside the organization's own key and is encrypted with Anthropic's key instead. Both fields are part of user profiles, one of the data types that CMEK (customer-managed encryption keys) leaves uncovered.